`original_input_tokens`, nested under `context_management` in a Claude API token counting response, is the prompt's token count before any clearing. It is returned when the request includes `context_management` for context editing (beta). The top-level `input_tokens` field is the final count after the edits. In the output below, the prompt shrinks from 70,000 tokens to 25,000, and in Python the savings are `response.context_management.original_input_tokens - response.input_tokens`.

```json
{
  "input_tokens": 25000,
  "context_management": {
    "original_input_tokens": 70000
  }
}
```